**I'd like to watch tokens arrive live while my Claude batch runs. Do I just turn on `stream` in each request?**

That setting isn't allowed there. A request inside a Message Batches API batch can't set `stream`. The API (`POST /v1/messages/batches`) works asynchronously: you submit the requests, wait until processing has ended, and then read the results.

Three other settings share the restriction. A batch request can't set `speed`, it can't set `fallbacks`, and its `max_tokens` can't be 0. If one helper function builds request bodies for both your regular Messages API calls and your batches, make it omit `stream`, `speed` and `fallbacks` on the batch path and give `max_tokens` a nonzero value. Async tools (the wait tool, or `status` on a `tool_result`) are excluded from batches as well.